# Diagnosing a failed session fork (TypeScript Agent SDK)

If forking a session in `@anthropic-ai/claude-agent-sdk` ends in an exception, check the inputs in turn. Is the session identifier really a UUID? Can that session be found, and does it hold any messages at all? If a cutoff was given through `upToMessageId`, does some message in the transcript have that `uuid`? A "no" to any of these questions makes the TypeScript Agent SDK's `forkSession()` throw.

```typescript
import { forkSession } from "@anthropic-ai/claude-agent-sdk";

// sessionId: session UUID; messageUuid: uuid of a message in its transcript
try {
  await forkSession(sessionId, { upToMessageId: messageUuid });
} catch (err) {
  console.error("Fork failed:", err);
}
```